A person using Claude Code from a Claude Free, Pro or Max account is on the consumer side of Anthropic's products, which Anthropic addresses apart from its commercial offerings. That distinction matters when reading about SOC 2 Type I & Type II, ISO/IEC 42001:2023, ISO 27001:2022 and the HIPAA-ready configuration. These credentials, as listed in the Anthropic Privacy Center, are stated for commercial products, with Claude for Work and the Anthropic API given as examples.